Pricing and billing on Claude Platform stay as they were when a platform merely starts marking which end customer each Claude API request is for, since that step changes neither by itself. There is one link to billing to know about: a platform that uses Linked billing needs a way to say which customer gets billed. Both tasks, attributing requests and naming the customer to bill under Linked billing, rely on the user profile.